**How reg-feed-watcher closes its output**

The `reg-feed-watcher` skill of the regulatory-legal plugin, in Anthropic's claude-for-legal repository, tells Claude to finish with the next-steps decision tree described in the `## Outputs` section of the plugin's CLAUDE.md. Claude is to tailor the options to what the feed check just produced. Five default branches exist: draft the X, escalate, get more facts, watch and wait, and something else. The skill calls them "a starting point, not a lock-in" and states: "The tree is the output; the lawyer picks."